The `@0` suffix on `@anthropic-ai/bedrock-sdk` selects the last major version of the Anthropic TypeScript SDK for Amazon Bedrock from before API version `2026-10-21`. That is the install for the `bedrock-runtime` endpoint, where Claude models numbered 4.6 or lower do not support `2026-10-21`.

```bash
npm install @anthropic-ai/bedrock-sdk@0
```

Anthropic's example for listing available models depends on one more package, AWS's Bedrock client:

```bash
npm install @aws-sdk/client-bedrock
```